Access to a Claude artifact can come through a folder, so the artifact's own `claude_artifact_sharing_updated` records do not tell the whole story in the Compliance API feed (GET `/v1/compliance/activities`). A move is recorded as `claude_artifact_moved` or `claude_artifact_folder_moved`. When someone changes a folder's sharing, the entries are recorded against the folder as `role_assignment_granted` and `role_assignment_revoked` activities.